Hebbia, an AI platform for knowledge work, has what its Claude customer case study calls a twofold relationship with Claude. First, Hebbia offers Claude to its customers as a model choice. Second, the company uses Claude internally to power core features of the platform, with meta-prompting (prompts that generate other prompts) described as a cornerstone of that internal approach.